**Look for objects before sending real traffic**

New objects showing up in your Google Cloud Storage bucket are what to look for before a workspace carries traffic that must be stored there. A successful Admin API response isn't enough, since the change lags behind the request. If another workspace already writes to the same bucket, fresh objects prove nothing about this change, so ask the Anthropic account team. The delayed operation is attaching a bucket for customer-owned storage, part of the Enterprise Frontier Safeguards beta.